Two categories made up the audit activity that Anthropic described as tracked on March 30, 2026: admin and system activities, and resource activities. Updating account settings is an example of the former, since it changes configuration, while deleting a skill is an example of the latter, being a user-driven action on resource data. This two-part division describes what was logged at announcement by the Compliance API on the Claude Platform.